**App Attest among Claude Platform's four authentication methods**

App Attest authenticates iOS and macOS apps that call the Claude API directly from a device. It is one of four authentication methods that Anthropic compares for Claude Platform, next to API keys, CLI sign-in, and Workload Identity Federation. With App Attest, each installation uses Apple's service of the same name to prove that it is a genuine, unmodified build, and Anthropic issues a token that expires after 1 hour. The method works only for requests sent to `api.anthropic.com`. Apps use it through the Claude for Foundation Models Swift package, which is in beta and requires the OS 27 betas.